A moving company connects its dispatch agent to a fleet vendor's MCP server, which exposes the vendor's tools. The dispatcher keeps a handwritten list of those tools and checks it monthly, worried that a new one will appear and run unnoticed.

Claude Managed Agents (beta) makes the list unnecessary as a safeguard. In the MCP toolset, set the permission policy in `default_config` to `always_ask`, which holds calls for approval. Then set `auto`, where the server evaluates each call, one tool at a time in `configs`. A tool the server adds later, or any tool lacking its own policy, still waits for approval.

Read-only tools such as truck lookup get `auto`. Tools that change data also get `auto`, unless you cannot undo their changes outside the sandbox; permanently deleting a job record gets `always_ask`. The Java and PHP SDKs call the default `defaultConfig`; C# and Go use `DefaultConfig` and `Configs`.